A user who wants to see a chart in the terminal starts by asking for one. That is the first step Anthropic described on November 20, 2026, when it announced terminal charts for its command-line interface. The request goes to Claude Code, and the resulting chart comes from the mod built into it, called easel.